**Inventory-planner skill: velocity over in-stock days**

Anthropic's inventory-planner skill, part of its small-business plugin, tells Claude to calculate an item's sales velocity (units sold per day) using only the days the item was actually in stock. Out-of-stock days are to be treated as suppressed demand rather than slow sales. In the skill's illustrative example, a Merv 11 filter sold 12 units in the 8 days it was available, so planning uses 1.5 per day instead of the 0.43 per day produced by averaging over 28 days.